**What the night-shift operator needs on hand**

A hotel group's housekeeping planner uses self-hosted Claude Managed Agents. A new operator is writing herself a checklist for shutting down a misbehaving session at 3 a.m., and her draft opens with "kill the container."

Two items belong above that line. The first is equipment: stopping a sandbox by hand takes an administrator's credential and a terminal, set up the same way as for pausing an agent. The second is a pause. She pauses the session's own agent before touching the sandbox, and that agent can be a coordinator, so she checks which agent the suspect session actually belongs to.

The order matters because, without the pause, a new sandbox can repeat the tool call that she was trying to end. With the agent paused, she moves on to stopping the sandbox, force-stopping the work item, and replacing credentials.